**Worked example: marking four statements about Claude's memory tool**

A developer preparing a short talk on the memory tool, the feature that lets Claude store and retrieve files across conversations, drafted four statements. Each one is marked below with a verdict and a corrected wording.

**Statement 1: "On AWS, only Claude Platform on AWS has the memory tool."**
Wrong. Three AWS routes support it: Claude Platform on AWS and both Bedrock variants, named Amazon Bedrock and Amazon Bedrock (bedrock-runtime). On every one of them the tool is reached through the Messages API and covers all models.

**Statement 2: "On Google Cloud you need the Anthropic-managed version."**
Wrong. It makes no difference to availability whether Anthropic or Google manages the Claude Models on Google Cloud offering, because both versions provide the memory tool through the Messages API for all models. The draft also skipped Microsoft Foundry, which supports the tool on the same terms.

**Statement 3: "The memory tool is eligible for zero data retention."**
Correct but incomplete. Zero data retention (ZDR) eligibility comes with a qualifier that has to travel with the claim. The corrected wording is: "The memory tool is ZDR eligible, and restrictions apply to Covered Models."

**Statement 4: "HIPAA eligibility carries the same Covered Models qualifier."**
Wrong as a description of the listed statuses. The memory tool is eligible for HIPAA readiness, and that status reads simply "Eligible". The note about Covered Models is attached to the ZDR status.

The final slide read: available through the Messages API for all models on three AWS routes, two Google Cloud versions, Microsoft Foundry and the Claude API; ZDR eligible with Covered Models restrictions; HIPAA eligible.